**Ticket routing with Claude: what it is and what a project needs**

Ticket routing is the job of sorting incoming customer support tickets so that each one reaches the right place. With Claude, this is a classification task: Claude reads a ticket and labels it by intent, urgency and other criteria. The work runs in a fixed order. A developer writes a classification prompt and deploys it, then evaluates the routing that results and improves it.

Four things must be in place before that work starts:

1. The Anthropic SDK, installed.
2. A credential for the Claude API.
3. Access to the existing support ticketing system, along with familiarity with how it works.
4. A sample set of historical support tickets to test against.

The credential can take more than one form. Workload Identity Federation is an option for a service, and CLI sign-in is an option for a developer working on their own machine. A team might use CLI sign-in while drafting the prompt on a laptop and Workload Identity Federation once the router runs as a service.

One input matters as much as any item on that list: the user intent categories, meaning the labels that describe what a customer wants from a ticket. How effectively Claude routes tickets is directly proportional to how well those categories are defined. Accurate classification depends on a carefully defined list, so the team should settle that list as part of building the workflow.